**Q: What do I need to install to follow the Claude Cookbook Text to SQL notebook? I only have `anthropic` so far.**

You need four more Python packages. The Claude Cookbook guide "Text to SQL with Claude" (published September 23, 2024) installs everything in one notebook cell:

```
%pip install -q anthropic pandas voyageai matplotlib seaborn
```

That command covers `anthropic`, which supplies the Python client for Claude, along with `pandas`, `voyageai`, `matplotlib` and `seaborn`. Run it at the start of setup, before the imports and before creating the test SQLite database. One caution comes with it: you may need to restart the notebook kernel to use the updated packages, so try a restart if the new versions aren't being picked up.